Site visitors are affected right away when Claude makes a Bloomreach Search merchandising write, because the change goes straight to the live search configuration. Marketing campaigns and scenarios get a draft stage, but Search merchandising writes do not. The behavior applies to Loomi Connect, the Claude marketplace plugin whose write tools cover creating or updating Search ranking rules and A/B experiments.